Requiring approval for the file tools `Write` and `Edit` does not catch file changes that Claude makes through shell commands in Claude Desktop. An administrator of a third-party (3P) deployment who wants those commands to prompt too gives `Bash` the value `ask` alongside the other two tools. All three entries go in the managed-configuration key `builtinToolPolicy`. Approval requests do not hold a scheduled task forever: in the Claude tab, calls that remain unapproved are skipped once two hours have passed.